# Four habits from Claude Haiku 4.5 code to unlearn on Claude Sonnet 5.6

Code accumulates shortcuts that fit the model it was written for. These four, plausible in a Messages API application built on Claude Haiku 4.5, no longer fit Claude Sonnet 5.6.

### Habit: hard-coding 1,568

```python
# Claude Haiku 4.5
MAX_LONG_EDGE_PX = 1568
MAX_VISUAL_TOKENS = 1568

# Claude Sonnet 5.6
MAX_LONG_EDGE_PX = 2576
MAX_VISUAL_TOKENS = 4784
```

These are the limits for each image. Rescaling points or bounding boxes with the lower pair can give wrong coordinates silently. The higher limits also raise cost: a 2,000×1,500 image needs about 2.5 times as many tokens. Code from Claude Sonnet 4.6, Sonnet 4.5 or Sonnet 4 needs the same update.

### Habit: extracting tool arguments with a regular expression

Claude Sonnet 5.6 can escape arguments differently from Claude Haiku 4.5, Sonnet 4.5 and Sonnet 4. A standard JSON parser is the right way to read them. If the code dates back to Claude Sonnet 4, also inspect exact-match checks, since strings now keep trailing newlines.

### Habit: disabling a tool by leaving it out

Omitting a tool from a mid-conversation request is treated as editing earlier turns. An error isn't guaranteed, and without one Claude Sonnet 5.6 might continue calling the missing tool. Send a `tool_removal` block, currently in beta, to take it away.

### Habit: cleaning history before a fallback

Stripping thinking blocks before handing a conversation to a different model is unnecessary. Send the whole history whether a router, rollback or fallback causes the switch. The API drops the blocks the target can't read and bills nothing for them. Keeping them also pays off later, because Claude Sonnet 5.6 reads its own blocks again when the conversation returns to it.